While building a script for the bar at the bottom of Claude Code, a data engineer named Aisha needs a label for her saved git results. It has to stay the same as long as she works in one conversation and differ from the label in her other terminal. She is considering generating a random token herself.

Claude Code already supplies one. The status line feature sends the script JSON session data on stdin, and that data includes a `session_id` field. The value is stable for the lifetime of a session and unique per session, which are the two properties a cache filename needs. In Python she reads it like this:

```python
import json, sys

data = json.load(sys.stdin)
session_id = data['session_id']
```

She then puts it in the name, as in `statusline-git-cache-{session_id}`. Process identifiers such as `os.getpid()` don't work, because they change on every invocation.